**Q: Our night shift starts on one date and finishes on the next. Which day gets its output in the Claude for Manufacturing daily production report?**

That depends on your site's `production_day` attribution rule. The daily-production-report skill describes it as configured per site, with two options: the day the shift started or the day it ended. The report states which convention is in use.

The skill's OEE reference lists cross-midnight shifts among its four denominator traps for availability, noting that a three-shift plant has a shift of this kind. Getting the rule wrong moves a whole shift of output to the wrong day, which makes one day look bad and the next look good.